Removing all of a Bundle's instructions through the Claude Tag API (beta, Claude Enterprise organizations only) works with either of two values, yet one of them may never leave the client. Certain clients drop fields set to `null`, so the API sees no such field and keeps the existing text. Code that must clear the instructions should therefore call Update Bundle with `instructions` (`Instructions` in C# and Go) set to an empty string.